**Q: I just started at a foundation and keep hearing about "financial due diligence" as a pain point. What is it, and why did the McGovern Foundation see it as broken?**

In philanthropy, financial due diligence is the process of reviewing a nonprofit's finances before awarding it a grant. Anthropic's case study on the Patrick J. McGovern Foundation and its Grant Guardian tool describes this step as lacking standardization across the industry, which creates inefficiencies and inconsistencies that hurt both funders and applicants. It also points to staffing: many organizations rely on people without specialized financial training to analyze complex documents, and those documents arrive in various formats. The result, according to the case study, is time-consuming manual work and potential errors.